A nightly import at a gardening supply chatbot crashes with a missing-key error on some records of Anthropic employees viewing content, while others load cleanly. The records are Access Transparency events, read as `anthropic_access` activities from the Compliance API Activity Feed, and three of their fields are conditional. `workspace_uuid` is present only when the access was scoped to a workspace. `transparency_log_leaf_index` is present only when the event has a leaf in the organization's transparency log (beta), an append-only signed record of events. `user_profile_id`, in the tagged `uprof_...` format, is present only when the content was created under a user profile. In Python, the import should read them as optional:

```python
workspace_uuid = event.get("workspace_uuid")
leaf_index = event.get("transparency_log_leaf_index")
user_profile_id = event.get("user_profile_id")
```

An absent field here is expected and doesn't signal a damaged record.